Kenji leads a backend team at a game studio. Half of his engineers work in a terminal and half in an editor, and he asks how the choices his IT admin makes centrally will reach their coding assistant.

The link is a sign-in. In the Enterprise Admin Console beta that Anthropic's changelog announced on November 20, 2026, developers sign in to their organization from Claude Code in the terminal or in VS Code. Claude Code then applies the console settings as managed settings, meaning settings the organization controls for the tool. An admin has to turn this sign-in on first, because it is off until then. One exception matters: a computer that already has any Claude Code managed setting ignores the console unless those settings name the organization. The beta is for organizations Anthropic has set up on the console.